**A colleague claims the fastest model is the only sane choice for live customer chat. We already stream our Claude responses. Is she right?**

Not necessarily. In some cases, streaming makes it possible for a Claude support chatbot to use a more advanced model that has a higher base latency.

The reason is the progressive display. Streaming shows the customer the answer piece by piece as it is generated, instead of holding everything back until the response is complete. That mitigates the impact of a longer processing time, because the customer has text to read along the way.

Two limits apply. Streaming softens the effect of the extra processing time without removing it, and the benefit holds in some cases, not all. Your colleague's concern about latency is real, but your streaming setup means a more advanced model is still an option to consider.